Receiving Claude Code's tool approval prompts on a phone became possible in version 2.1.81, provided the channel server declares the permission capability. The feature that forwards the prompts is the permission relay for the `--channels` flag. A restriction followed in release 2.1.83: while `--channels` is active, the plan-mode tools are disabled, and so is `AskUserQuestion`.